**How a Zoom server response reaches a callback on Windows**

A response from Zoom servers does not go straight to the application's callback. It lands on an SDK thread, which places a Windows message in the application's queue, and the callback waits until the application retrieves the message through `PeekMessage()` or `GetMessage()` and dispatches it. The third link in that chain is the application's own job. The Zoom plugin's Windows message loop guide attributes this path to the COM/Windows messaging that the Zoom Windows SDK uses for asynchronous work.